Courses is the Claude Platform learning resource that teaches through lessons. It offers step-by-step instruction on building with Claude, Anthropic's language model, and it is found at https://academy.claude.com/courses. The host name is academy.claude.com, which differs from the platform.claude.com domain where the Claude Cookbook and the Glossary are published.